**Q: What does a Slack channel need before Claude Tag can fix bugs there?**

A code connection, for example GitHub. This one is required: Claude Tag uses it to read your repository and to open draft pull requests with its fixes. Connections are checked per channel, so confirm that the channel where you plan to post bug-fix prompts has one. You can ask Claude directly in that channel:

```text
@Claude what can you access from this channel?
```

If no code connection shows up, an admin can add it. Once the connection is in place, you can paste a bug-fix prompt into the channel or thread where the bug was reported.